**Support staff keep asking why particular Claude API requests were declined. Can my Java backend show them a category or a reason?**

Use `stopDetails()` on the response. In the Claude Java SDK it is included when `stopReason()` equals `Optional.of(StopReason.REFUSAL)`, and it offers two structured fields, `category()` and `explanation()`.

```java
if (response.stopReason().equals(Optional.of(StopReason.REFUSAL))) {
    response.stopDetails().ifPresent(details -> {
        details.category().ifPresent(c -> System.out.println("Category: " + c));
        details.explanation().ifPresent(x -> System.out.println("Explanation: " + x));
    });
}
```

There are three `.ifPresent(...)` calls because three values need unwrapping: the details object, the category, and the explanation. Compare the stop reason against `Optional.of(StopReason.REFUSAL)`, not the bare constant. Replace the print statements with whatever writes to your support tool.